A business owner needs about ten seconds to check a price whose basis is visible. Given a figure with no visible origin, the owner cannot verify it and redoes the proposal manually, which is the very work that was meant to be removed. That argument is why the pricing method reference of the proposal-builder skill, part of Anthropic's small-business plugin in the anthropics/knowledge-work-plugins GitHub repository, has Claude rely on the owner's real past charges instead of industry averages, general estimates or numbers that merely sound plausible.